**From a case that never moves to a written proposal**

A train case whose score has stayed flat for several rounds is one signal of where to look when improving a Claude-powered app against an eval. Other routes include ranking cases on the target metric, comparing weak results with strong ones, and checking how metrics move together. Scores guide which transcripts get read, and the reading ends in a suggested change whose brief justification names the exact traces behind it, stored in `vN/change.md`. In eval hill-climbing, this work belongs to the analyzer subagent.